**Deploy command for the EFS storage stack? And does region matter?**

The Enterprise Frontier Safeguards (EFS) CloudFormation template from the Claude Console goes out as one stack:

```bash
aws cloudformation deploy --stack-name anthropic-storage-<RoleDigest value> \
  --region us-east-1 --template-file <file> \
  --capabilities CAPABILITY_NAMED_IAM \
  --parameter-overrides OrganizationId=... BucketName=... RoleDigest=...
```

`RoleDigest` is the 20-character value that makes the stack's role names unique. The Console's version of this command has your values filled in and may add options. Afterwards, press "Test setup" in the Console.

Region does matter. Use `us-east-1` unless the Console shows a different region, in which case put that one in `--region`. A bucket located anywhere other than the region entered in the Console fails "Test setup".